To execute a call that Claude requested, an application needs to learn which tool to run, which arguments to pass, and which call the result belongs to. A Claude API response gives these as `name`, `input`, and `id`. In the Python SDK, filtering the `content` of a `client.messages.create` response by type retrieves them:

```python
call = next(block for block in response.content if block.type == "tool_use")
print(call.id, call.name, call.input)
```

The object carrying all three fields is the `tool_use` block.